**Q: New to MCP. Was there ever talk of caching a sampling prompt by giving it a key, so I don't have to mark where the shared part ends?**

Yes, as an idea for later. SEP-1577 (Sampling With Tools, created 2025-09-30) floated a "whole prompt" or prompt-prefix cache with an explicit key, as in the OpenAI API. It was an out-of-scope follow-up for sampling, the Model Context Protocol feature that lets a server ask the client for a model completion.

The SEP listed two advantages. It is simpler for users, who don't need to think about where the shared prefix stops, and it implicitly supports updating the cache, maybe even as a subtree. The drawbacks were that it is possibly harder to implement and less storage efficient. SEP-1577 defined no cache key parameter.